**Memory tool: prefix and canonical path checks in Python**

A handler for the Claude API's memory tool can guard against path traversal with two checks. First, confirm that the path starts with `/memories`. Second, resolve it to its canonical form and verify that the result remains within the memory directory. Built-in path utilities help, such as Python's `pathlib.Path.resolve()` and `relative_to()`. This Python sketch assumes the files are stored locally at `/memories`:

```python
from pathlib import Path

MEMORY_ROOT = Path("/memories").resolve()

def validate(path: str) -> Path:
    if not path.startswith("/memories"):
        raise ValueError("Invalid path")
    resolved = Path(path).resolve()
    resolved.relative_to(MEMORY_ROOT)  # raises ValueError if outside
    return resolved
```